**I filtered our organization's rate limits by model and got a 404. I expected an empty list. Is the endpoint broken?**

A 404 is the defined result for an unmatched filter. When the `model` query parameter on `/v1/organizations/rate_limits`, the organization endpoint of Claude's Rate Limits API, matches no rate limit group, the request fails with a 404 error instead of returning empty `data`.

Every model your organization has access to matches its group, so a correctly written ID for such a model will return an entry. Check the string for typos and confirm that your organization can use the model. You can also repeat the call without the filter and read each entry's `models` list, which shows the model IDs and aliases that count against each group.